Messages API requests sent to any Claude model through a Bedrock platform can be recorded as traces and inspected in an observability platform. Tracing of Managed Agents sessions, by contrast, is not listed there. That is the scope of OpenTelemetry tracing, which follows the vendor-neutral OpenTelemetry standard, on Amazon Bedrock, and the same scope applies to Amazon Bedrock (bedrock-runtime).